**Q: My understanding is that a Zoom Rivet app has to stick to a single module. Is that right?**

No, modules can be combined in one app. The rivet-sdk skill in the partner-built Zoom plugin gives two examples. For a bot that also needs channel lookup, it pairs `ChatbotClient` with `TeamChatClient`. For admin automation, it pairs `UsersS2SAuthClient` with `MeetingsS2SAuthClient`. Selecting one or more modules is the first step of the Rivet lifecycle that the skill describes. If you do combine them, note that the same skill says multi-module apps should give each module a unique port.